Two kinds of conversation share a bulk run at an event-catering company using `claude-opus-5-6`: draft menus, where losing Claude's earlier reasoning is acceptable, and final quotes, which should fail if their history was altered. The developer is about to split them into separate jobs, assuming that one policy covers a whole job.

Splitting is unnecessary. Message Batches take `block_binding` per item, inside that item's `params.thinking`. Its `prefix_mismatch_behavior` field decides what happens to a thinking block that fails the prefix check because content before it changed. A quote item carries:

```json
"params": {"thinking": {"type": "adaptive", "block_binding": {"prefix_mismatch_behavior": "error"}}}
```

It resolves as `errored` when a block fails. A menu item puts `"drop_block"` in the same place, which drops invalid blocks. The setting's beta header is `anthropic-beta: thinking-binding-controls-2026-08-01`.